**`skills`, `allowedTools` and `tools`**

Setting the `skills` option in the Claude Agent SDK automatically adds the Agent Skills you enable to `allowedTools`, so you don't list them there yourself. The `tools` option needs more care. If you also pass an explicit `tools` list, it must contain `"Skill"`, because Claude needs that entry in order to invoke skills.

```typescript
const options = { skills: "all", tools: ["Skill", "Read"] };
```